Sandboxes that predate the egress gateway in a Kubernetes install of self-hosted Claude Managed Agents cannot start their workers once it's on. An environment that has run no sessions skips the cleanup. Otherwise, first save the `/workspace` files you want, because the cleanup permanently deletes them for all sessions, even finished ones. Stop the dispatcher with `kubectl -n cma scale deployment cma-dispatcher --replicas=0` (the sandbox-side `helm upgrade` restarts it). Run `kubectl -n cma delete sandboxwarmpools --all` and `kubectl -n cma delete sandboxclaims --all`, adding `kubectl -n cma delete sandboxes --all` on Google Kubernetes Engine. You're done when `kubectl -n cma get sandboxes,pods,pvc` comes back empty.